**Worked example: stretching a Claude usage limit**

Priya uses Claude Opus to plan projects and draft documents, and she is using up her limit sooner than she would like. Her first idea is to move everything to a less capable model. Before doing so, she works through how usage is counted.

Claude measures usage in tokens, the small units of text it processes. Reading her prompt, processing her files, thinking and writing the response are all counted in tokens, and all of them draw from her limit. Two settings affect the rate. The model determines what each token costs, and more capable models generally cost more per token. The effort level affects how many tokens a task takes.

Effort signals how hard the model should work. Raised, it has Claude think longer, call more tools and check more of its work, which is more thorough but slower and uses limits faster. Lowered, it has Claude take a quicker and more direct pass.

Priya compares her two options:

- Switching to a less capable model changes cost and capability together.
- Lowering effort on Opus changes cost and keeps the model's judgment and reasoning intact.

The recommended first move is the second one, so she lowers effort.

She also reconsiders the idea that a cheaper token always means a cheaper job. The figure that matters more is cost per task. A more capable model often completes a difficult task in fewer turns, so on long or hard work it can cost less overall despite the higher price per token. This is one reason Anthropic recommends starting on Opus. For her long planning projects, Priya stays on Opus and watches how many turns each one takes.